**I run a small engineering team and heard StudyFetch got new Claude releases into its product in about two days. Is that right?**

That is right as a typical figure. Anthropic's case study on StudyFetch, the education company behind the Spark.E AI tutor, says it implemented new Claude features rapidly, typically within 48 hours of release. The word "typically" matters: 48 hours was the usual turnaround, and it is not stated as a guarantee for every release. The case study describes this as an agile approach to innovation and credits the fast adoption of new Claude releases with helping StudyFetch maintain its competitive edge in AI-powered education.